`/claim-chart`, a skill in the litigation-legal plugin of Anthropic's claude-for-legal GitHub repository, instructs Claude to load context before it builds any chart. The first file is the practice profile at `~/.claude/plugins/config/claude-for-legal/litigation-legal/CLAUDE.md`, which supplies the user's role, the work-product header, decision posture, document storage and case-theory scaffolding. The second is the active matter's `matter.md`, which supplies the claims, defenses, side, jurisdiction, phase and theory.